An ID such as `proj_01AbCdEf23GhIj` and an ID such as `wrkspc_01AbCdEf23GhIj` go into the same Terraform argument, on different platforms. The `proj_` form, or the word `default`, identifies a Bedrock project for Claude Managed Agents on Amazon Bedrock, where the Anthropic provider falls back to `default` if you give nothing. The `wrkspc_` example is a workspace ID, which the provider block must include on Claude Models on Google Cloud (Anthropic managed) and on Claude Platform on AWS. In all three cases the argument is `workspace_id`.

```hcl
provider "anthropic" {
  platform       = "bedrock"
  aws_region     = "us-east-1"
  aws_account_id = "123456789012"
  workspace_id   = "default"
}
```